**`evaluate_retrieval` and `evaluate_end_to_end` on the baseline**

`evaluate_retrieval` and `evaluate_end_to_end` are the two Python functions that the Claude Cookbook guide "Retrieval augmented generation" (July 2, 2024) runs on its basic RAG pipeline. The first takes the retriever `retrieve_base` and returns average precision, recall, mean reciprocal rank (MRR) and F1, plus per-question lists. The second takes `answer_query_base` and returns overall accuracy with a list of per-question verdicts. Their argument orders differ: the evaluation data comes before the database in one and after it in the other.

```python
avg_precision, avg_recall, avg_mrr, f1, precisions, recalls, mrrs = evaluate_retrieval(
    retrieve_base, eval_data, db
)
e2e_accuracy, e2e_results = evaluate_end_to_end(answer_query_base, db, eval_data)
```